When an application built on the Claude API needs Claude to look something up online and cite what it found, the feature that fits is the web search tool. A user might ask, for example, about quantum computing breakthroughs in 2025: Claude can run searches on that topic and then cite the results. Anthropic executes this tool on the server side. Its name in a request is `web_search`, and its versions include `web_search_20250305` and `web_search_20260209`.